**Budgeting development time for a custom worker**

Self-hosting a sandbox in Claude Managed Agents (beta) always means running a worker, which executes the agent's bash and file tool calls on your machines and sends the results back. On one platform it also means building that program, because you write your own instead of running a prebuilt worker. Plan for that coding work if you use Claude Models on Google Cloud (Anthropic managed).